**Q: We run our Claude Enterprise MCP tunnel with Docker Compose on three hosts. I figure I should rerun setup on all three so they match, right?**

Don't do that. With Docker Compose, setup belongs on the first host only, never on the hosts you added later. Running it on an added host can have two effects: it can add a second certificate authority (CA) to the tunnel, and it can replace the certificate on that host.

An added host uses its first host's CA. So run setup from the first host's deployment directory, and keep `data/` there, because it can hold a CA already on the tunnel. For research preview tunnels in claude.ai, these instructions apply only on release 3.0.0 or later.